Following the team's usual runbook, a developer at a weather-data startup tries to switch Claude off in an unused Slack channel before removing it. The API refuses the switch-off, and the runbook seems stuck at step one.

The explanation is that a restricted compliance configuration applies. Zero data retention is one example of such a configuration. Under one, the Claude Tag API (beta, Claude Enterprise organizations only) refuses Terraform applies that set up a channel, attach a Bundle, or change a setting, and editing `enabled` is a setting change.

Removal is the exception: the API removes the channel even while Claude is on. The developer leaves `enabled` untouched and proceeds to destroy the `anthropic_beta_claude_tag_slack_channel` resource, knowing that the channel's sessions and memory go with it and can't be restored.